Changing one layer while holding the other still shows where a result in an eval of a Claude agent comes from. Keep the model and restore context that a template was dropping, or keep the template and swap the model, when that is practical. Absent tools, small step budgets and early-give-up retry policies deserve the same test, because an observer could mistake any of them for weak capability. The experiment separates scaffold limitations from model limitations.